Stopping a Claude Managed Agents agent from delegating takes more than deleting the `subagents` lines from Terraform. With the Anthropic Terraform provider, the beta `anthropic_beta_agent` keeps whatever value it already has for a removed setting, and this holds for `workflows` and `advisor` as well. An explicit off value is needed within the agent's `multiagent_20261001` object, and that value is `disabled = {}`:

```hcl
subagents = { disabled = {} }
```